Before approving a new logging integration, a department head asks a plain question: will it show what staff typed to the model, or only things like sign-ins and settings?

For the Claude Platform Compliance API, the answer is the latter. As announced on March 30, 2026, it tracks admin and system activities (changes to access or configuration) and resource activities (user-driven actions that create or modify resource data). Together these two categories cover user login and logout events, account setting updates, workspace changes, and other organizational audit events.

Inference activities are outside its scope. The API does not log them, and Anthropic's examples of such activities are user interactions with the model and model activities. The department head can therefore expect the activity feed to show a login or a workspace change, and not to show an exchange with Claude.